root-cause-capa, a Claude for Manufacturing skill, tells Claude to carry the open questions of a nonconformance report (NCR) forward and never to close them by omission. It gives three cases. A scope with `qty_suspect_is_minimum` is printed "at least N" in section D2 of the 8D report and in the customer pack. An `escape_possible` NCR keeps its shipment check open in D3. A null `qty_found` stays null, together with its reason.